Request signing is the gap that rules out one tool for Claude in Amazon Bedrock. A developer targeting the Messages API on the `bedrock-mantle` endpoint has two ways in: cURL, which signs with its `--aws-sigv4` option, and the Anthropic client SDK. The tool left out is the `ant` CLI, since it has no signing for `bedrock-mantle` requests. That limit doesn't extend to Amazon Bedrock's other endpoint, `bedrock-runtime` (home of `InvokeModel` and `Converse`), which can be called from the CLI.